**Since pivot.claude.ai shows me the authorization code, I assumed that page also swaps it for the token. Is that how the Claude Office add-in works?**

It isn't, and a network capture on a test machine shows it. The `POST` that exchanges the code originates from the add-in frame. For Vertex AI sign-in it goes to `oauth2.googleapis.com`, and for an MCP connector it goes to that connector's authorization server.

That request includes a secret needed to redeem the code: the `client_secret` of your organization's Google OAuth client for Vertex AI, or the `code_verifier` (the Proof Key for Code Exchange value the add-in generates locally) for an MCP connector. Search the capture for that value and you won't find it in any request to `pivot.claude.ai`.